Curiosity, more than any deadline, drives the question from a solo developer whose houseplant-care app sends leaf photos to Claude Sonnet 5 and gets text advice back. She wants to know what Anthropic chose to do when putting this model into the world, and she assumes that the only formal write-up would be a set of test results, so she has been piecing the story together from forum threads.

The Claude Sonnet 5 system card covers more than she assumes. It is Anthropic's document for this model, and it records two things: the safety evaluations of Claude Sonnet 5 and the deployment decisions made for it. She can open https://www.anthropic.com/claude-sonnet-5-system-card and read about the decisions directly from Anthropic, in the same document as the evaluations. Claude Sonnet 5 was released June 30, 2026, and is now a legacy model.